**Tool search tool and the 30–50 tool threshold**

For libraries that have grown beyond 30–50 tools, the tool search tool on Claude Platform is worth evaluating. Claude's ability to pick the right tool degrades once the number of available tools exceeds that range. Tool search, available on Claude 4.5 and later models, loads a focused set of relevant tools on demand, so each choice is made among a handful of definitions. Selection accuracy therefore stays high even when the full catalog runs to thousands of tools.